**A `cellsOf` helper for `Raster`**

`cellsOf` is a small JavaScript function that a Claude Code mod can define to build the `cells` string of a `Raster`, the terminal's grid element. It accepts rows of `[character, color]` pairs, expands every pair into a code point, a color and a background, and encodes the numbers as base64. The background here is always `DEFAULT_COLOR`, the terminal's default.

```javascript
const DEFAULT_COLOR = 0x01000000

function cellsOf(rows) {
  const numbers = rows.flat().flatMap(([char, color]) => [char.codePointAt(0), color, DEFAULT_COLOR])
  return new Uint8Array(Uint32Array.from(numbers).buffer).toBase64()
}

Raster({ key: 'grid', columns: 3, rows: 2, cells: cellsOf(rows) })
```